AIPA (820 ILCS 42) and HB 3773 are two separate Illinois laws in the AI Governance Currency Watch, a reference file of Anthropic's AI Governance plugin (anthropics/claude-for-legal) with status as of May 2026. AIPA concerns video interview consent and has been in force since 2020. HB 3773 is the Human Rights Act AI amendment, in force since January 1, 2026; under it employers may not use AI to discriminate in hiring, promotion, discipline or discharge, and notice is required. The file states that HB 3773 is distinct from AIPA.